When the target workspace ID is already known, a login with the Anthropic CLI (`ant`) can bypass the browser's organization and workspace picker and bind to that workspace directly. The flag for this is `--workspace-id`, added to a profile login:

```sh
ant auth login --profile <name> --workspace-id wrkspc_01...
```

Leaving the flag off brings up the picker. In both forms, a profile (a saved Claude API login) that doesn't exist under that name is created by `ant auth login --profile <name>`.